"Compare against" is a branch picker in the diff view of a cloud session in Claude Code on the web. It was added in the Claude Code 2.1.274 release on September 17, 2026. With it, the session's changes can be diffed against any branch, whereas the view previously compared only against the base branch.